Session tool runner spans are an addition that three Anthropic SDKs make to Managed Agents tracing. In Python, TypeScript, and Go, once OpenTelemetry tracing is set up in the SDK, each tool that the session tool runner executes is traced. These tool spans sit alongside the request spans, which record what your code sends, such as events to a session. Python, TypeScript, and Go are the SDK languages named for this session tool runner tracing.